Resources for verification and triage should be planned before resources for additional scanning. The reason is volume: an initial model-driven scan of a codebase yields more findings than teams anticipate, and the majority need to be confirmed as exploitable and then prioritized. Anthropic issues this warning about funding the post-scan pipeline first in its guide "Using LLMs to secure source code."